**Isn't Tab just for autocomplete in Claude Code? I hit it on a permission prompt and a text box appeared.**

`Tab` has two jobs. While autocomplete suggestions are showing in the prompt input, it accepts whichever suggestion is selected.

The box you saw is its second job. On most permission prompts, the ones where Claude Code asks whether to allow an action, pressing `Tab` with **Yes** or **No** focused opens a comment field on that option. You can use it to attach a comment to your answer. If you opened the field by accident, press `Tab` again to close it. Not every permission prompt supports this, only most of them.